Reading Zoom Phone call data through Get call history, Get call history detail, Get call log details or Get call element involves the same pair of granular OAuth scopes in every case. According to the endpoint-to-scope tables in the Zoom plugin, a partner-built Claude plugin in the anthropics/knowledge-work-plugins repository, none of the four has an unsuffixed `phone:read:call_log` option. The scopes listed are:

```
phone:read:call_log:admin
phone:read:call_log:master
```